**Q: In the Claude Cookbook's scheduled repository reviewer, the PreToolUse hook already blocks reads outside the repo. Isn't the extra `disallowed_tools` rule dead code?**

No. It overlaps with the hook on purpose, as a second, independent layer. The service directory holds the env and session files, and the reviewer, built on the Claude Agent SDK for Python, blocks the Read tool there directly:

```python
if service_dir is not None:
    options.disallowed_tools = [f"Read(/{service_dir}/**)"]
```

You are right that the hook, a callback that denies Read, Grep and Glob calls resolving outside the repository, already denies those reads. The rule does not rely on it. It is set only when `service_dir` is passed to `review_options`, the function that builds the `ClaudeAgentOptions`. The companion script `scheduled_review.py` adds the rule, while the notebook's calls leave `service_dir` unset.